Running results are reserved, in the Claude Messages API, for calls to custom tools that the request defines. Two mistakes break that rule. Marking a bash tool or wait tool call with `status: "running"` is one, and the remedy is a single final result after the tool finishes. Dropping a custom tool's definition while its running result is still in `messages` is the other, and the remedy is restoring the definition for all later requests. Both return the 400 error `only when the call's tool is a custom tool that the request defines`.